**Getting the same workbook again next month**

When a report has to be produced again a month later, a script reruns identically, and it is also quicker than putting cells together one by one. Speed and repeatability are the two grounds on which Claude is told to generate the XLSX workbook with a script and not by hand. The instruction appears in the output template of report-builder, one of the skills in Anthropic's small-business plugin in the anthropics/knowledge-work-plugins repository.